`Me.segments`, according to the Common Room `watchlist` skill, lists segments that each hold contacts or organizations. Account queries are scoped with `groupSegmentId`. To reach the contacts at those accounts, the Contact filter nests an Organization group (`target` "Organization") carrying `groupSegmentId`. The `memberSegmentId` filter only matches a segment that holds contacts, such as a champion list. If one comes back empty, the skill says to check the segment's `entityCount` before reporting no changes.